**Growing a hand-written tool loop from one tool to many**

Going from one tool to several in a Claude API loop you wrote by hand requires no change to the loop. What's needed is a way to pick the function matching the name Claude requested. For every new tool, put its definition in the `tools` array sent with the request and add one branch for its name. Those branches live in a `switch` statement inside a dispatcher such as `runTool(name, input)`, shown here in TypeScript with two hardcoded lookups:

```typescript
const getWeather = (city) => `${city} today: 34F, snow flurries`;
const getForecast = (city) => `${city}, next three days: 38F, 45F, and 52F, sunny`;

function runTool(name, input) {
  switch (name) {
    case "get_weather": return getWeather(input.city);
    case "get_forecast": return getForecast(input.city);
  }
}
```